Second and later turns in a chemistry homework helper return a 400 from the Claude API. The developer traces it to storage: a shared logging helper wraps all text at 80 columns and cuts long fields, and the app rebuilds its history for Claude Mythos 5.2 from those logs.

The helper also processes `thinking` blocks, the content blocks that hold the model's reasoning together with a `signature`. A modified thinking block is its own 400 error, so text that was stored truncated or re-wrapped fails the request when it is replayed. This is distinct from the preserved thinking check on edits to the `system` prompt, `tools` or earlier messages, so a history that is otherwise untouched does not avoid it.

The app needs to store each thinking block exactly as the API returned it, outside the formatting helper, and send it back verbatim.